**Q: I'm logging a hearing from last week with `/matter-update` and overriding the date. `last_updated` in the matter log always gets today's date regardless, right?**

Not in that case. The `/matter-update` skill in Anthropic's litigation-legal plugin sets `last_updated` to today by default, but to the event date if the user overrode the date. With your override, the field takes the date of last week's hearing. The skill's note on this field says that the log tracks when the record was last touched. The file in question is the matter log, `~/.claude/plugins/config/claude-for-legal/litigation-legal/matters/_log.yaml`. Besides setting `last_updated`, the skill applies any field changes from the update to that file.